### Status vanished after offboarding

*Yesterday I removed a customer's eligibility mark for Enterprise Frontier Safeguards (EFS). Today their user profile shows `programs.efs` as `null`. I expected `rejected` or something. Did I break it?*

Nothing is broken. An empty `programs.efs` is the expected result once your platform removes the eligibility mark. The spelling varies by SDK language: `null` in general, `None` in Python and Rust, `nil` in Ruby, and `Optional.empty()` in Java. C# and Go name the field `Programs.Efs`.

The identical value means trouble only when you never removed the mark. In that case, follow Anthropic's "A customer has no status" procedure. Your monitor therefore has to know whether the mark was removed before deciding how to treat an empty status.